A logistics software vendor deploys its dispatch assistant on different clouds for different customers: some on AWS, one on Google Cloud, a new one on Microsoft Foundry. The team wants the assistant to remember depot details between conversations and needs to know whether one approach works everywhere.

The memory tool, which lets Claude keep files across conversations, has stable status on each of these platforms:

- Claude API
- Amazon Bedrock
- Amazon Bedrock (bedrock-runtime)
- Claude Platform on AWS
- Claude Models on Google Cloud (Anthropic managed)
- Claude Models on Google Cloud (Google managed)
- Microsoft Foundry

On the model side, every Claude 4 and later model supports it, including `claude-opus-5-6`, `claude-sonnet-5-6` and `claude-haiku-5-5`. No beta header is required. The vendor adds `{"type": "memory_20250818", "name": "memory"}` to `tools` and implements a client-side handler that runs Claude's file operations on storage the vendor controls.